The ELA teacher plan written by the `k12-lesson-differentiation` skill states one learning objective for the Below, At and Above tiers, carried over unchanged from the lesson being differentiated. Its header also has a learner needs line. When the teacher gave no specific needs, that line reads "UDL defaults applied — sentence supports and vocabulary support across all tiers." UDL stands for Universal Design for Learning. If the teacher did specify needs, the line describes those needs instead.